Three local coverage tools come with the CMS Coverage connector for Claude, which covers Medicare Part B only. `search_lcds` searches Local Coverage Determinations (LCDs), the regional coverage policies from Medicare Administrative Contractors (MACs). `search_proposed_lcds` looks for pending policy changes. `search_articles` finds detailed billing and coding guidance, including CPT/HCPCS codes and ICD-10 requirements.